**Lowering effort as the thinking control on three Claude models**

The effort level is the setting that reduces adaptive thinking on Claude Fable 5.2, Claude Sonnet 5.5, and Claude Haiku 5.5. Adaptive thinking is the Claude Platform mode in which the model settles for each request whether to reason and for how long, and effort is a calibrated level that steers that choice. On these three models, a prompt that asks for less reasoning does not reliably produce less, so a lower effort level is the tool to use. After changing it, compare `thinking_tokens` in the response's `usage.output_tokens_details` across a sample of real traffic.